**Q: From what I've heard, nCino Mortgage LO MCP only covers loans and borrowers, so there's nothing in it for partners. Correct?**

That's mistaken. nCino Mortgage LO MCP, the Claude marketplace plugin that lets loan officers manage their nCino Mortgage pipeline from Claude, has seven partner tools among its 22:

- `ncino_mortgage_create_partner`
- `ncino_mortgage_get_partner`
- `ncino_mortgage_list_partners`
- `ncino_mortgage_update_partner`
- `ncino_mortgage_enable_partner`
- `ncino_mortgage_disable_partner`
- `ncino_mortgage_send_partner_invite`

Four of them follow the create, get, list and update pattern that the plugin also uses for loans, loan applications and borrowers. The remaining three are named for enabling a partner, disabling a partner and sending a partner invite. Enable and disable tools appear only in the partner group.